# Worked example: counting input tokens for a browser use request

Suppose a Messages API request to Claude Opus 5.5 declares the browser use tool, which lets Claude act on webpages in a browser your application runs. The `tools` array holds this entry:

```json
{ "type": "browser_toolset_20260801" }
```

Standard tool use pricing applies, and the tokens come from two places.

**Part 1: the definition.** The entry expands into 27 default member tools. Their definitions plus the tool use system prompt add about 6,600 input tokens. The figure is about 6,670 on Claude Sonnet 5 and about 6,610 on every other supported model. Four optional members exist, and turning on all four adds about 880 tokens.

| Configuration | Claude Opus 5.5 | Claude Sonnet 5 |
| --- | --- | --- |
| Default members | about 6,610 | about 6,670 |
| Defaults plus all four optional members | about 7,490 | about 7,550 |

The count moves down when you disable members through the entry's `configs` field.

**Part 2: the results.** Each tool result you send back consumes further tokens. A screenshot or zoom image is billed as image input. Text counts as well: accessibility trees, page text, and console or network entries. If the conversation so far contains three screenshots and one accessibility tree as tool results, those four items come on top of the figure in the table.

**Checking the estimate.** The table values are approximate. Before sending, the token counting endpoint gives an estimate for your request. After sending, the `usage` field of the response gives the exact count.